**Interactive Mode (tag mode) triggers in Claude Code Action**

Interactive Mode, also known as tag mode, is one of the two execution modes of Claude Code Action, the GitHub action in anthropics/claude-code-action. It activates only when the workflow gives no explicit `prompt` input. Under that condition, three triggers start it: an `@claude` mention in a comment, assignment of an issue to the claude user, and application of a label. The mode is described in `docs/experimental.md`, a page whose features are marked unstable and unsupported for production use.